A graduate student in a medical device course keeps mixing up the three routes to the US market and cannot remember where to look up past examples or the rules for each.

The Clinical Trial Protocol skill, a Claude Code skill in Anthropic's anthropics/healthcare repository, pairs each FDA device pathway with one database and one regulation in its resource table.

The 510(k) pathway, or premarket notification, uses the 510(k) Database when searching for predicate devices and 21 CFR 807 Subpart E when understanding 510(k) requirements. The De Novo pathway uses the De Novo Database when finding novel device precedents and 21 CFR 860.260 when understanding the De Novo process. The PMA pathway, or premarket approval, uses the PMA Database when researching Class III approvals and 21 CFR 814 when understanding PMA requirements.